"Almost like an incident commander" is how one operator characterized a model that can dispatch faster models to get quick signals and then coordinate, which the operator said removes that burden from them. This customer, who is unnamed, also said the model works out how to operate inside new and ambiguous systems it has not encountered. The remarks concern Claude Fable 5.2 and are quoted on Anthropic's solutions page for AI agents.